Ravi maintains developer tooling for his team and is chasing an intermittent failure in Claude Code. He needs logs, and he moved his personal Claude data to another directory months ago, which makes them harder to find.

Debug logs exist only for periods when debug logging was on. He can switch it on by starting Claude Code with `--debug` or by running `/debug` inside a session, and per-session logs are then written to `debug/`, normally `~/.claude/debug/`.

Sessions run through `claude remote-control` have their own per-session logs in `child-logs/`. That folder is the exception to Ravi's move. The `CLAUDE_CONFIG_DIR` environment variable relocates personal settings, session history and plugins, yet `child-logs/` remains in `~/.claude` regardless. He should collect what he needs promptly, since Claude Code deletes both kinds of log after `cleanupPeriodDays`, 30 days by default.